A graduate student, Amara, has a file ID and an Anthropic API key, and she wants to pull the file's contents from a terminal without writing a program first. She is unsure where the key goes.

A single curl command against Download File, in the beta Files API of the Claude API, does the job. The request is a GET to `api.anthropic.com`, with the key sent as a bearer token in the `Authorization` header:

```bash
curl https://api.anthropic.com/v1/files/$FILE_ID/content \
    -H 'anthropic-version: 2026-10-21' \
    -H "Authorization: Bearer $ANTHROPIC_API_KEY"
```

Before running it, Amara sets `FILE_ID` to the file's ID and `ANTHROPIC_API_KEY` to her key. The double quotes around the authorization header let the shell fill in the variable. This form is for the Claude API directly; Claude Platform on AWS, Google Cloud and Microsoft Foundry use other hosts and credentials.